The Claude API's raw Server-Sent Events (SSE) stream, which clients see when using HTTP without an SDK, follows this order for a simple text response:

1. `message_start`
2. `content_block_start`
3. `content_block_delta`
4. `content_block_stop`
5. `message_delta`
6. `message_stop`

`message_start` fires once at the beginning and `message_stop` once at the end. `content_block_delta` fires for each token or chunk of text.